**Workspace scope of MCP tunnels**

MCP tunnels on Claude Platform (research preview) are workspace-scoped. A new tunnel belongs to whichever workspace is selected in the Claude Console when you create it. Use the workspace picker in the sidebar to select the intended workspace first, and then click **New tunnel** on the **MCP tunnels** page.